**Same usage tier, same token limits across models? Asking because our nightly batch of Claude Opus 5.5 calls is moving to Claude Fable 5.2.**

The tier alone doesn't tell you. Claude Fable 5.2 has a rate limit of its own, separate from the one for Claude Opus 5.5, and its token limits are lower at each tier. A nightly load that fits comfortably on `claude-opus-5-5` could therefore exceed what `claude-fable-5-2` allows your organization. Look up your Claude Fable 5.2 rate limits and compare them with the job's peak token usage before you move production traffic.